Nothing much happened at Gareth's bike repair shop this month. He has stopped reading reports that always end with three must-do tasks, because they look the same whatever the numbers say.

Anthropic's small-business plugin (anthropics/knowledge-work-plugins) anticipates this in its growth-pulse skill, which warns against manufacturing three urgent actions on a quiet month. If every pulse, the skill's growth report, produces three, the owner learns they are filler and stops reading. "The credibility of the recommendation is the asset," the gotchas file says. Its bad example lists generic ideas unprompted by any number: test a new ad channel, review pricing, think about a referral program. The good example names one item the data supports:

```
1. Nothing urgent this week. The engine is steady.
   The one thing worth watching: referral share has grown three months running
   with no effort behind it. Worth a deliberate test next month.
```